"Agent orchestration" is one of the four topics taught in Anthropic's "Claude Code: Advanced" workshop. It covers four techniques in Claude Code: subagents, custom agents, parallel sessions with git worktrees, and loops for long-running work. Beyond the techniques themselves, the topic addresses the judgment needed to decide when each one should be used.